Accepting the right code execution tool version does not prove that a model can call your tools from code. Programmatic tool calling requires `code_execution_20260120` or later, and Claude Haiku 4.5 takes those versions while still lacking the feature. The one Haiku model listed with support is Claude Haiku 5.5, available for it through the Messages API on Microsoft Foundry (hosted on Anthropic), Claude Models on Google Cloud (Anthropic managed), Claude Platform on AWS, and the Claude API.